Nadia designed a two-color nameplate with Claude, and three people now want the file. An animator needs only the shape, a friend will print it, and a machinist wants to open it in engineering software.

Claude 3D Builds, in beta on Pro, Max, and Ultra plans, has an export format for each of them. Nadia clicks "Share," then "Export," and chooses one. STL carries the shape only and works with most 3D programs, which suits the animator. 3MF is for 3D printing with colors and print settings, so her friend gets that one. STEP opens the design in other computer-aided design (CAD) programs, making it the machinist's choice. A STEP file holds the shapes without the feature history, and meshes such as scans can't be exported as STEP.